**Per-organization activation of organization webhook endpoints**

Organization webhook endpoints, a beta Claude API feature for webhook endpoints owned by the organization rather than a workspace, are turned on by Anthropic one organization at a time. Until that has happened for a given organization, its calls to `POST /v1/organizations/webhooks/{webhook_endpoint_id}` return `404`. This holds even when the request includes the required `anthropic-beta: webhooks-2026-10-07` header. The feature is not available to organizations that have HIPAA readiness enabled.